**Q: A colleague told me `COST_BASIS_INVENTORY` and `ROLLUP_BREAKDOWN` need extra filters in TRES Finance or they come out useless. True?**

True, according to the rules of the tres-report-create skill. `ROLLUP_BREAKDOWN` requires `identifier_In`, the list of rollup parent hashes to decompose, and without it the report is empty. `COST_BASIS_INVENTORY` requires exactly one `children_Asset_AssetClass_In` value, an asset-class id. With none or several, the report finishes with `status: ERROR`. `COST_BASIS_INVENTORY` is also an exception to the usual way of choosing the trigger query. Normally the query is matched to the report's `entitiesType`, but this report is triggered via the `transaction` query, not `organizationBalance`.